A backend developer is designing a database table that mirrors which connectors her coworkers have asked for in claude.ai. Twelve designers asked for the same one, so she expected twelve rows from the API, each with its own key. She received one object and found no `id` at its top level.

That is how the Connectors API (beta, Claude Enterprise organizations only) models the data. A Connector Request gathers all the requests that an organization's members make in claude.ai's connector directory for a single connector. One exists per directory connector that a current member has asked for. It has no ID of its own and is identified by `directory_connector.id`.

When she reads `GET /v1/organizations/connector_requests`, sending the required header `anthropic-beta: ce-connectors-2026-09-16`, she should use `directory_connector.id` as her table's primary key and keep one row per connector, not one per person.